**Q: Our users see a "Dangerously always allow" button on approval cards in the Claude Office add-in. What does it do, and can we hide it?**

That button switches the user to the permission mode shown as "Skip all permissions". To remove it from approval cards, add this slug to the `disabled_features` configuration key of the Claude for M365 add-ins:

```text
disabled_features=permission_mode.dangerously_always_allow
```

Users already in "Skip all permissions" are moved to "Accept all edits", not to "Ask before edits". If you want everyone kept in "Ask before edits", use `permission_mode.accept_all_edits`, which blocks both of the other modes. Don't confuse this button with a connector's "Always allow" button, which no slug or configuration key removes.